**If I leave a session sitting at `requires_action` for a while, will the agent pick things back up by itself?**

The next move is yours. When a Claude Managed Agents session emits `session.status_idle` with `stop_reason.type` `requires_action`, the agent is waiting for an event from your client, such as a `user.tool_confirmation` for a call that needs approval or a `user.custom_tool_result` for a custom tool you execute. Send the answer and keep reading the stream.

Self-hosted sandboxes have one exception. If the session is `requires_action`-idle and no call is pending for you to answer, the worker has failed the work item it claimed. A loop that keeps waiting there never finishes. Surface the failure, fix the worker host, and send `user.interrupt` to re-queue the work.